**Q: I'm writing a backend in Go. Can I use Anthropic's Agent SDK there, or at least get some help running tools?**

The Agent SDK is not yet available for Go, so a Go project can't be built on it for now. The Anthropic Go SDK does cover the Claude API itself, meaning you can send message requests to Claude models from Go code. It also supports tool use, where Claude calls tools that you provide, through `BetaToolRunner`. That tool use support is in beta, as the `Beta` prefix in the name signals. For a Go backend, the available pieces are therefore direct Claude API calls and the beta `BetaToolRunner` for tools.